A developer maintains a recipe-planning app in Python. His tests fake network replies with a mocking library that patches `httpx`, and production code hands the Anthropic client a custom timeout object. He is preparing to upgrade to version 1.0 of the Anthropic Python SDK and wants both to keep working.

Version 1.0, released August 20, 2026, moves the SDK's HTTP layer from `httpx` to `httpx2`, a maintained, API-compatible fork. Custom `http_client`, `Timeout`, and transport objects now have to be built from `httpx2`, so his timeout import changes. Code that uses the `DefaultHttpxClient` helpers needs no edit, because those are unchanged.

Tracing and mocking libraries that patch `httpx` need one extra step, a call made at startup:

```python
import httpx2

httpx2.alias_httpx()
```

He puts that call at the start of his test setup, and would do the same at app startup for a tracing library that patches `httpx`.